**Can I add `workspace_id` to my admin provider block so that one block targets a particular workspace too?**

Generally no. In the beta Anthropic Terraform provider on the Claude API, a `provider "anthropic"` block that uses an organization-level credential, such as an `org:admin` login, can't set `workspace_id`.

One exception exists from provider version 0.2.0. An API key that isn't scoped to a workspace acts in the workspace that `workspace_id` names. This applies to an unscoped API key only, and an Admin API key doesn't qualify.

If you need organization resources and Managed Agents resources in one configuration, and the workspace already exists, use two provider blocks: an unaliased one with a workspace credential, and one with `alias = "admin"` for the organization-level profile.